An IT administrator at a trading house keeps an inventory of every add-on that staff connect to Claude, and for each one he records exactly which actions it exposes. An analyst has asked to add Rystad Energy's research library.

The connector in question is Ask Analytics, and his inventory entry is short because it provides two tools, meaning actions that Claude can call:

```
get_latest_sync_date
get_relevant_documents
```

These match the two things the connector does. It finds relevant Rystad documents by query, with optional date filters, returning key content and metadata, and it reports when the library was last synced. Ask Analytics is read-only and never modifies data in the user's Rystad account.